Ingrid's company hosts a server that lets Claude look up shipments in its logistics app over MCP. The code sits in an internal repository, and a colleague told her that getting listed for Claude users means publishing something on GitHub.

That applies to plugin bundles, not to what she has. In Anthropic's directory, the catalog of plugins and connectors people browse inside Claude, the fitting submission type is an MCP connector: one remote MCP server that people connect to in order to reach a developer's app or data. It is submitted by the server's URL, and no repository is needed. Ingrid opens the developer portal at claude.ai/directory/manage from an account allowed to submit on a paid plan, selects **Submit new**, chooses **MCP connector**, and follows the connector checklist and submit page. Once listed, it appears as a connector that people connect to from the directory.